# Two families of identifiers in the `sources` schema, compared

In the Anthropic Terraform provider (public beta), the `anthropic_beta_claude_tag_slack_channel` resource describes a Slack channel set up for Claude Tag. Its read-only `sources` block reports the settings level that each setting comes from, and it names channels and workspaces in two different ways. The attribute name and the prefix of the value tell the two apart.

| Attribute | Found at | Identifies | Prefix |
|---|---|---|---|
| `slack_channel_id` | `slack_channel` | the channel | `slch_` |
| `slack_channel_id` | `slack_parent_channel` | the parent channel | `slch_` |
| `slack_workspace_id` | `slack_workspace` | the workspace | `slws_` |
| `channel_id` | `slack_grid_channel.slack` | the channel, by Slack's identifier | `C` or `G` |
| `workspace_id` | `slack_grid_channel.slack` | the workspace the channel is in, by Slack's identifier | `T` |

**The `slch_` and `slws_` family.** These strings sit directly on a level. The `slack_channel` level under `sources.enabled`, `sources.environment_id` and `sources.guest_policy` has a single read-only String, `slack_channel_id`. The workspace level follows the same design: `sources.enabled.slack_workspace` and `sources.environment_id.slack_workspace` each expose the read-only String `slack_workspace_id`.

**Slack's own family.** These strings appear inside a nested object, such as `sources.enabled.slack_grid_channel.slack`. That object has two read-only Strings, `channel_id` (for example `C0456EFGH`) and `workspace_id` (for example `T0123ABCD`). The same names and prefixes are used in the resource's top-level `slack` block, where both are required inputs:

```terraform
slack = {
  channel_id   = "C0456EFGH"
  workspace_id = "T0123ABCD"
}
```